A retailer's product-description generator is moving from the Claude API to Claude Models on Google Cloud (Google managed). Merchandisers like how quickly copy appears today with Claude Opus 5.5 and `speed: "fast"`, and the developer wants to keep that pace after the move.

That setting is fast mode, which gives up to 2.5x higher output tokens per second from the same model. The model choice needs a second look on the new platform. On Claude Models on Google Cloud (Google managed), fast mode is available in the Messages API for Claude Fable 5.2, Claude Mythos 5.2 and Claude Opus 5.6. Claude Opus 5.5 is not listed for it there, and neither is Managed Agents.

To stay with an Opus model, the developer switches to Claude Opus 5.6 and keeps `speed: "fast"` on the Messages API request. Google Cloud sets fast mode prices on this platform.